**Q: Which Atlassian MCP skill helps sort issues by type and importance?**

That is `/triage-issue`, which categorizes and prioritizes issues. It is one of the skills available in Atlassian MCP, a Claude marketplace plugin that connects Claude Code to Atlassian Cloud products, including Jira, Confluence and Compass. The skill fits with the plugin's broader ability to create and manage issues through natural language commands. Other skills in the plugin handle different jobs: for instance, `/capture-tasks-from-meeting-notes` creates assigned Jira tickets from action items, while `/triage-issue` is the one for categorizing and prioritizing.